Two separate 60-second figures matter for memory stores in self-hosted Claude Managed Agents sandboxes (beta). One is how long a session may sit idle before the worker wraps up with it; this idle limit is a default that you can change. The other is the longest the worker's last sync can take, after which changes not yet uploaded are gone. Reaching the idle limit or ending the session triggers that last operation, which is called the final sync.